**Where the wallets and the contract sit in a TRES transaction diagram**

Two circles of radius 46, one centred at cx=90 and the other at cx=550, stand for the left and right wallets in an SVG whose viewBox is 640 wide. Between them sits a rounded rectangle for the smart contract, 160 wide and 110 high with rx=12, starting at x=248. Both circles use cy=`node_centre_y`, the shared vertical centre, and the rectangle's top edge is at `node_centre_y-55`. These coordinates must not be changed, according to tres-tx-story, the transaction-analysis skill in the TRES Finance plugin for Claude Code.